**Get, Update and Delete Service Account Workspace Member (Claude API, beta)**

Get, Update and Delete Service Account Workspace Member are three beta organization endpoints of the Claude API for one service account member of a workspace, identified in the path by `{service_account_id}`. `GET` retrieves it, `POST` updates it and `DELETE` deletes it. All three calls require an OAuth access token with the `org:admin` scope; Admin API keys are not accepted.

```
GET    /v1/organizations/workspaces/{workspace_id}/service_accounts/{service_account_id}
POST   /v1/organizations/workspaces/{workspace_id}/service_accounts/{service_account_id}
DELETE /v1/organizations/workspaces/{workspace_id}/service_accounts/{service_account_id}
```